**So I typed "how's it going?" mid-run, hoping to both get an update and unblock the open call. Neither happened. What did I misunderstand?**

Two things about Claude Managed Agents async tools. First, a `user.message` doesn't answer or cancel an open call, except after some stops. The call still needs its confirmation or its result.

Second, the timing of the reply is loose. The agent might respond before the open calls end or after, and it might hold off until one of its scripts (which it starts to make tool calls) gives output. Text in a response that also starts a script or waits for one might produce no `agent.message` event at all. Asking outright, as in "Send me a progress report", makes a visible report more likely while scripts are open.